# The six sections of a nonprofit's Claude use policy

A nonprofit on Claude's Team or Enterprise plan can set staff guardrails in a one-page AI use policy. Claude Academy's tutorial on data handling and AI use policy for nonprofits builds that page from six decisions. The admin (someone holding the Owner or Primary Owner role on the Claude account) makes them together with the signer, the leader who approves the policy. Each decision turns into one short section:

1. **Purpose**: why the organization uses AI, framed around time given back to staff.
2. **Encouraged, ask-first and off-limits work.**
3. **How Claude handles the organization's data.**
4. **A person checks the output.**
5. **Which tools.**
6. **Policy owner, Primary Owner, signer and review date.**

Section 4 belongs in every version of the policy. It says that a staff member reviews anything AI produces before it is sent externally, published, or used to make a decision about a person.

Section 5 points staff to the organization's Claude account and away from personal AI accounts. It names the connectors and skills that are on, because most of the time savings come from them, and it states whether memory is on. For the fictional Riverbend Community Services, Google Drive and Gmail are connected and encouraged, Salesforce is "not yet", and staff ask the policy owner before connecting anything else.

Section 6 records the policy owner's name and title, the Claude account's Primary Owner (there is one per organization), and the executive director who approved the policy, with a date. Riverbend's text promises a review in 90 days. The review comes sooner if Anthropic changes how it handles data or if the organization connects a new system that holds client information.